Hive-weight readings pulled by a beekeeping analytics agent suggested a faulty scale. The stronger model it consulted blamed a swarm instead, and the final report followed that view with no mention of the readings.

The developer can address this through Anthropic's suggested advice-handling block for the advisor tool, a beta feature (header `advisor-tool-2026-03-01`) in which an executor model consults an advisor model. When data already retrieved points one way and the advisor points another, the block tells the executor not to switch silently. It should raise the conflict in one more advisor call, phrased like this:

```text
I found X, you suggest Y, which constraint breaks the tie?
```

The advisor did see the readings but may have given them too little weight. One reconcile call is cheaper than committing to the wrong branch. The block sits directly after the suggested timing block in the executor's system prompt.